Instagram Reels Skills - Automations.app is a plugin listed in the Claude marketplace. It bundles 12 skills for Instagram Reels, and its listing describes all of them as instruction-only. The skills cover concepts, hooks, scripts, storyboards, pacing, captions, covers, accessible editing, production briefs, series, Insights analysis and creative tests. Among the skills named on the listing are reels-concept-angles, reels-cover-frame and reels-editor-handoff.